A product manager who codes a little opens the working file of an agent exercise, finds TODO comments, and expects step-by-step orders. In Anthropic's StockPilot workshop (Code with Claude 2026), the TODO comments in `agents/starter/agent.py` are "questions, not instructions". For each of the agent's tools she makes a choice among four: keep it, replace it with code execution, turn it into a skill (instructions read on demand), or delete it. The 30-minute build is arranged as three cycles of observe → diagnose → decide → verify, in which she looks at behavior, finds the cause with Claude Code, decides, and confirms with evals. The workshop suggests a path for the cycles, but calls it only one decomposition and says, "if you see a different one, try it."